**Who do I ask when the token for MCP tunnel setup has gone missing, and what if the replacement doesn't work either? We're on Claude Enterprise.**

Ask an Owner, meaning an Owner or Primary Owner. They open the tunnel's page from **Organization settings > Tunnels** in claude.ai and create a setup token for that same tunnel under **Setup tokens**. The same fix applies when setup failed with the token you had. If the new token fails the same way, contact your Anthropic account team.

Check your certificate option first: setup doesn't run at all when you use your own server certificate, which is the option that `kubectl apply` requires. For a research preview tunnel, this applies only on release 3.0.0 or later.